The Models API lets an application ask Claude Platform for the limits and capabilities of Claude Opus 5 in code. The model's ID on the Claude API is `claude-opus-5`. Its published figures include a 1M-token context window and a 128K-token max output on the synchronous Messages API, and a program that depends on such limits can query the Models API for the model's limits and capabilities.